A developer who wants quicker token output from Claude Opus 5 has a step to take before writing code: getting in touch with their account manager. That conversation is how access is obtained, as the faster inference option, called fast mode, holds research preview status for Claude Opus 5. Claude Opus 5.5 is in a different position, with fast mode marked available on the Claude API.